**With `seats: 1` in Claude Approvals, someone other than the author always has to approve, correct?**

No. If a person with write access opened the pull request, the author can count as one of the required approvers without approving, in a `seats` set that includes them. The author can therefore meet `seats: 1` alone, except on a fork's or an outside contributor's pull request.

Who qualifies depends on the commit. At the commit that the pull request was opened with, it's the person who opened it. After a later push, it's the person who both wrote and pushed the latest commit.

To require somebody else, exclude the known authors in the rule's verdict in `.claude/approvals.yml`:

```yaml
seats: [{ count: 1, from: [humans, "!pr/authors"] }]
```